An auction house forwards catalogue descriptions from Claude to its website as raw events. The developer also wants a record of why each description ended and what it consumed. He inspected the text chunks one after another and found neither detail in them.

He was reading the wrong event. In a Claude API stream, `content_block_delta` carries incremental content, while `message_delta` carries message-level updates, and those updates contain both `stop_reason` and usage. Code that handles raw events should watch for it:

```python
for event in client.messages.create(
    model="claude-opus-5-6",
    max_tokens=64000,
    messages=[{"role": "user", "content": "Describe lot 42"}],
    stream=True,
):
    if event.type == "message_delta":
        print(event)  # contains stop_reason and usage
```

This matters with `stream=True` on `messages.create()`, because the Python SDK does no final-message accumulation in that form. One handler on `message_delta` supplies both pieces of his record.